Menti by Mentimeter, a plugin for Claude, leaves the slides it generates open to change: the user can edit them and reorder them as much as they like. After that comes a choice about audience responses. They can be made visible to everyone, or they can be kept private, an option that Mentimeter's listing describes as a way to reduce bias.